Trail notes for a hiking-guide publisher sit in a folder that the main agent edits as it works. The helper sent to look up trail closures needs to read those notes and browse park websites, and the publisher's developer doesn't want it able to change a single file.

All agents in a Claude Managed Agents (beta) multiagent session share the container and filesystem, while each runs with the tools from its own config. The limit therefore belongs in the worker's `tools`. Switch the agent toolset off by default, then enable five tools by name. In the Python SDK, pass this to `client.beta.agents.create(...)`:

```python
tools=[{
    "type": "agent_toolset_20260401",
    "default_config": {"enabled": False, "permission_policy": {"type": "auto"}},
    "configs": [{"name": n, "enabled": True} for n in ("read", "glob", "grep", "web_fetch", "web_search")],
}]
```

The worker gets file reading through `read`, file search through `glob` and `grep`, and web access through `web_fetch` and `web_search`. Everything else in the toolset stays off.